**Missing earlier messages in a local copy of a cloud session**

A local copy of a Claude Code cloud session can lack its older messages. This happens when the session was compacted and loads from its last compaction, which leaves out whatever that compaction summarized. Users started being warned about the gap on October 26, 2026, in version 2.1.311. The warning was added to both the `claude --teleport` flag and the `/teleport` command.